`strictKnownMarketplaces`, the managed Claude Code allowlist of plugin marketplace sources, behaves in opposite ways when it is absent and when it is empty. Unset is the default, and users can then add any marketplace. An empty array is a complete lockdown: every marketplace source is blocked, and the official Anthropic marketplace is not exempt. The lockdown form in `managed-settings.json` looks like this:

```json
{
  "strictKnownMarketplaces": []
}
```